A fork, in the Claude Agent SDK, is a subagent that copies the conversation so far. Other subagents start with a fresh conversation. From Claude Code v2.1.302, Claude can start forks in an application that has configured nothing for them. It does so by calling the Agent tool, the tool through which Claude invokes subagents, with this input value:

```text
subagent_type: "fork"
```